The most alarming line in the logs of a florist's delivery-routing agent complains about UDP receive buffer sizes. Since the link to the internal route server is down, the developer starts researching how to enlarge the host's buffers.

That effort targets the wrong line. In MCP tunnels on Claude Platform (research preview), cloudflared might log warnings about UDP receive buffer sizes, and these are a tuning hint for QUIC, a UDP-based transport protocol. They are not an error.

The cloudflared logs are still the right first stop for a tunnel that won't connect, but the common causes are two others:

- The `TUNNEL_TOKEN` is missing, has expired, or was copied incorrectly.
- A firewall blocks outbound TCP/UDP on port 7844 to the tunnel edge.

The developer sets the buffer warning aside and checks the token and the firewall rule.